A colleague's handover note for a museum audio-guide project lists four identifiers and a file path, with no labels. The developer who inherits it must feed them to a GitHub Actions job that calls the Claude API.

They are Workload Identity Federation (WIF) settings. WIF exchanges GitHub's identity token, a JSON Web Token (JWT), for a short-lived Anthropic access token, and the Anthropic SDK picks up five variables from the job's `env`. Each value's shape shows where it belongs:

```yaml
env:
  ANTHROPIC_FEDERATION_RULE_ID: fdrl_...
  ANTHROPIC_ORGANIZATION_ID: 00000000-0000-0000-0000-000000000000
  ANTHROPIC_SERVICE_ACCOUNT_ID: svac_...
  ANTHROPIC_WORKSPACE_ID: wrkspc_...
  ANTHROPIC_IDENTITY_TOKEN_FILE: /tmp/gha-jwt
```

The `fdrl_` value is the federation rule, the `svac_` value is the service account, and the UUID is the Anthropic organization. The `wrkspc_` value names the workspace and is required when the rule covers multiple workspaces. The path tells the SDK which file holds the JWT that an earlier step writes.